**`renames` in `marketplace.json`**

`renames` is a map in a Claude Code marketplace file from an old plugin name to a target. A target can be one of three things: a name in `plugins[]`, another key in `renames`, or `null`.

```json
"renames": {
  "old-lint": "mid-lint",
  "mid-lint": "lint",
  "legacy-tool": null
}
```

This example assumes `lint` is listed in `plugins[]`. `claude plugin validate` reports an Error on `renames.<old>` when the chain does not resolve, or when the target is not a valid plugin name.